Elena is writing the script that launches runner machines for queued Claude Code cloud sessions. On her test setup some launches fail, and she wants a record of each request to inspect afterward.

The Claude Code self-hosted orchestrator, the optional process that starts runners as sessions queue, has a flag for this. Self-hosted environments are in public beta on Team and Enterprise plans. `--debug-dir <path>` writes debug files to disk for each spawn request. The flag is unset by default.

```
claude self-hosted-runner orchestrator --hooks-dir /etc/claude/hooks --debug-dir /tmp/orchestrator-debug
```

Elena can read those files while she works on her `spawn-runner` hook, the required hook in `--hooks-dir`. The flag is for debugging only and shouldn't be set in production, so she removes it before rolling the orchestrator out to her team.